**Claude can't find a file it made earlier**

Returning to a quiet Slack thread, you may find that Claude no longer has a file or draft it created there. The remedy is to ask Claude to make it again. Anything posted in the thread, pushed to a branch, or opened as a pull request is still available. The loss comes from how Claude Tag handles the isolated workspace it uses for each thread: after a stretch of inactivity the workspace is recycled, taking with it files that existed nowhere else.